A paralegal keeps a spreadsheet listing every company policy and the person responsible for it. The attorney he supports is setting up a monitoring tool and dreads dictating the whole list again.

She doesn't have to. In the policy-library step of `/regulatory-legal:cold-start-interview`, a skill of the regulatory-legal plugin in Anthropic's claude-for-legal repository, Claude first asks whether an index already exists: a spreadsheet, a table of contents or a wiki page mapping each policy to its owner. She can paste the contents or share a file path, and Claude imports it rather than making her rebuild it from memory. If she says "no," Claude asks questions one at a time: where policies live (Drive, SharePoint, Confluence, Notion), whether there is a naming convention or index or just files, and who owns which policy, so gaps reach the right person.